**Annotated command: the Claude API unlink endpoint, line by line**

This cURL command disconnects a Linked billing customer from your app. Linked billing is part of Claude Platform OAuth, a Beta Service that can change and might not be fit for production use.

```bash
curl https://api.anthropic.com/v1/user_profiles/uprof_01HV9Z/unlink \
  -H "authorization: Bearer $ANTHROPIC_AUTH_TOKEN" \
  -H "anthropic-version: 2026-10-21" \
  -H "anthropic-beta: user-profiles-search-2026-08-30" \
  -H "content-type: application/json" \
  -d '{"oauth_app_id": "clid_01ABcDeFgHiJkLmNoPqRsTuV"}'
```

- **URL:** The route is `POST /v1/user_profiles/{id}/unlink` on `api.anthropic.com`, and `uprof_01HV9Z` is the customer's user profile. The alternative, a revocation request, is sent to `auth.claude.com`.
- **`authorization`:** `ANTHROPIC_AUTH_TOKEN` carries the access token of your operator service account. A revocation request is authenticated with your app's client authentication.
- **`anthropic-beta`:** The unlink endpoint requires `user-profiles-search-2026-08-30`. A revocation request has no beta header.
- **Body:** `oauth_app_id` is your app's client ID. No connection is named, because the endpoint always ends all of your app's connections on the profile. A connection is the record linking the customer's Claude organization to that profile. A revocation request ends the same set when it sends `user_profile_id`, and it can end just one when it sends `connection_id`.

**Reading the reply.** The IDs come back in `revoked_connection_ids`, and the list is empty when the profile had no active connection.

**If the status is `503`.** Treat the unlink as possibly partial. Take each `connection_id` that you had on record before the failed call and send a revocation request for it to `auth.claude.com`. No deadline applies to this recovery. It finishes what the failed call left and leaves alone any connection that the customer has made since.